**If I ask Claude to pull quotes and the document has nothing on the topic, what then? I don't want it forcing a match.**

Give Claude a fallback phrase for that case. An example prompt for auditing a privacy policy against GDPR and CCPA does so in its first step:

```text
1. Extract exact quotes from the policy that are most relevant to GDPR and CCPA compliance. If you can't find relevant quotes, state "No relevant quotes found."

2. Use the quotes to analyze the compliance of these policy sections, referencing the quotes by number. Only base your analysis on the extracted quotes.
```

Step one supplies an acceptable answer when nothing fits. Step two ties the analysis to what was extracted, with each quote referenced by number and nothing else allowed as a basis. The structure transfers to other documents once you change the subject. It reduces hallucinations without ruling them out.